Document is the Glean Client REST API object found in the `document` field of each search result. Its `id` is the index-wide document ID, the value that `/getdocuments` takes. `datasource` gives the source app name, and `docType` is a datasource-specific type. It also has `title`, `url` and `metadata`, an object that includes `datasource`, `documentId`, `createTime`, `updateTime` and `author`. The enterprise-search skill's API reference extracts fields from it this way:

```bash
jq '[.results[] | {title, url, datasource: .document.datasource, id: .document.id}]'
```